**Edit tool and files that changed on disk (Claude Code)**

Claude Code's Edit tool can still modify a file that changed on disk after Claude last read it. Two conditions apply: `old_string`, the text to replace, matches the current content exactly and unambiguously, and Claude Code can read the file without prompting. The result then notes that the file carries other changes, so Claude re-reads it before edits that depend on surrounding content. In any other case, such as a stale `old_string` or one matching more than once without `replace_all`, Claude reads the file again before editing.